# Decision Guide: Which Content Safeguard Fits a Claude API Product?

Anthropic suggests several intermediate and advanced safeguards for products built on the Claude API. Find the situation that matches yours.

**You are looking for a safety filter to switch on.**
There is none to enable. Real-time safeguards from Anthropic already run on API inputs and outputs by default, with no additional opt-in filter. If you want further checks, add your own moderation layer in your application, using the options below.

**Your product has a narrow purpose.**
Build a customization framework, an intermediate safeguard that limits how end users interact with Claude. It can take two forms: users work from a limited set of prompts, or Claude reviews only a specific knowledge corpus you already have. Either form decreases users' ability to behave in ways that violate Anthropic's policies.

**You want to check prompts before Claude receives them.**
Run a moderation API against all end-user prompts before they are sent to Claude, to ensure they are not harmful. This is an advanced safeguard, and it covers every prompt.

**You need something to judge whether content is harmful.**
Use Claude for your content moderation. Anthropic lists this in the advanced tier, alongside the moderation API approach.

**You use Claude through Bedrock and want to evaluate real traffic.**
Activate your private S3 bucket to store prompts and completions (Claude's responses) for your own evaluation. This intermediate safeguard is specific to Bedrock customers.

| Need | Safeguard | Tier |
|---|---|---|
| Narrow the interaction | Customization framework | Intermediate |
| Keep prompts and completions on Bedrock | Private S3 bucket | Intermediate |
| Screen prompts before sending | Moderation API | Advanced |
| Moderate content | Claude as moderator | Advanced |